When you count tokens for a conversation whose thinking blocks fail the prefix check (their earlier content was changed), you can choose the handling as you would for a Messages request to a model with preserved thinking. No separate beta is involved. On the Claude API, send this header with the token counting request:

```text
anthropic-beta: thinking-binding-controls-2026-08-01
```

Under that header, token counting takes `prefix_mismatch_behavior` inside `thinking.block_binding`, for example with the value `"drop_block"`, which the 400 "bound to a different conversation" error suggests.